**Partial reads and files that Edit refuses (TypeScript Agent SDK)**

A whole-file read that goes over the token cap is paginated automatically, and only a partial first page is returned. The flag for this is `truncatedByTokenCap`. Separately, a file can be one that the Edit tool would refuse, with the reason given as `utf16be`, `utf32le`, `not_utf8`, `nul` or `utf16le_odd_length`. That reason is stored in `notText`. Both belong to the `"text"` variant of `FileReadOutput`, which the `Read` tool returns in the TypeScript Agent SDK.

```typescript
import type { FileReadOutput } from "@anthropic-ai/claude-agent-sdk/sdk-tools";

function check(out: FileReadOutput) {
  if (out.type !== "text") return;
  if (out.file.truncatedByTokenCap) console.log("partial first page");
  if (out.file.notText) console.log("Edit would refuse:", out.file.notText);
}
```